**A 400 error after upgrading to Claude Opus 5.6**

Suppose an application thinks with a token budget on Claude Sonnet 4.6, and a developer changes only the model to Claude Opus 5.6. The Claude API answers with a 400 error. The cause is the leftover extended thinking setting, `thinking.type` equal to `"enabled"`, which no Claude 4.7 or later model accepts. Migrating the request to adaptive thinking (`"adaptive"` as the type, with `budget_tokens` removed) has to come before the model switch.